A colleague tells the maker of an iOS 27 gardening app that a certain Claude API capability is switched on by adding a special header to the request. The maker looks for a place to put it in the Swift code.

Such a header is a beta header, and Claude for Foundation Models cannot send one. This beta Swift package connects Claude to Apple's Foundation Models framework and surfaces only what the framework's provider protocol can express, which leaves beta headers out.

One parameter can look like the answer:

```swift
ClaudeLanguageModel(
  name: .sonnet5,
  auth: .proxied(headers: ["X-App-Token": "..."]),
  baseURL: URL(string: "https://api.example.com/claude")!
)
```

The `headers` given to `.proxied` have a different job. They go to the developer's own back end on every request so that the proxy can authorize the caller. For direct access to the Messages API in another language, Anthropic offers the Client SDKs.